A community forum's moderation assistant has a branch that runs whenever the API pauses to summarize a long session. The developer wrote it as a test for `response.stop_reason == "compaction"`, and occasionally the branch is skipped, leaving moderators with an empty answer.

The assistant uses threshold compaction with `"pause_after_compaction": True`. This beta feature of the Claude Messages API (header `compact-2026-01-12`) summarizes older context into a `compaction` block at a token trigger. The stop reason is an unreliable signal here: if the summary was blocked, `stop_reason` is `"refusal"` instead of `"compaction"`. Searching `response.content` for the block catches both cases. In the Python SDK:

```python
compaction_block = next(
    (block for block in response.content if block.type == "compaction"), None
)
```

A result other than `None` means the request reached compaction. The code then inspects `compaction_block.content`, which is `None` when no summary was generated.